**When to use an agent with Claude**

An agent gives Claude a goal and a set of tools and expects Claude to figure out how to complete the goal. Use one when you're not sure exactly what task or task parameters you'll give to Claude. The alternative, a workflow, is a predetermined series of calls to Claude, and it is meant for cases where you can picture the exact steps or where your app's UX constrains users to a set of tasks.